**Q: My clients seem to care about different things in my design work than I do. Does Claude Academy's creative course say anything about that gap?**

It does. The Creative Value Lens lesson in the AI Fluency for Creative Work course teaches that mismatches between your priorities and those of your audience or market are worth naming, and surfacing them is one of the lesson's goals. The lens supplies the vocabulary through its three kinds of value: Creative Expression (the experience the work produces), Human Connection (the relationship it facilitates), and Distinctiveness (what makes it unlike any other work). You might find, for example, that you care most about Distinctiveness while your clients care most about Connection.